What it means to be the human in the loop, how AI can serve as a learning partner, how AI can be used in career planning, and the 4D Framework are the topics a student is asked about once more at the end of one Claude Academy course. They form the subject matter of the final quiz in "AI Fluency for students", whose 8 questions go back over these areas.